# Worked example: Yarn failures under Claude Code's HIPAA settings example

An administrator deploys `settings-hipaa.json` from the anthropics/claude-code repository to Linux computers. Under its `sandbox` block, the Bash commands Claude runs start in the sandbox, with credential files and variables hidden, and only managed settings can list the hosts they reach. Claude Code (local mode) exits at startup if the sandbox can't start.

**Failure 1: an install from a private registry.** The file hides `~/.npmrc` and the npm, Yarn, Corepack and Bun token variables from sandboxed commands, so an install that needs a registry token fails there. The README says to keep tokens in the variables and out of configuration files such as `~/.yarnrc.yml` and `~/.bunfig.toml`. Those files stay readable because Yarn and Bun can't start without them.

**Failure 2: Yarn 1.x.** This version reads `~/.npmrc` on every run, so it fails whenever that file exists.

**Failure 3: every `yarn` command stops after tightening.** The administrator added home-directory files that later run or configure tools outside the sandbox to `sandbox.filesystem.denyWrite`, each with a matching `Edit` rule in `permissions.deny`. The additions followed the README's examples: `~/.yarnrc`, `~/.yarnrc.yml`, `~/.bunfig.toml`, `~/.bashrc`, `~/.profile`, `~/.zshrc`, `~/.gitconfig`, `~/.config/autostart` and `~/Library/LaunchAgents`. On one computer `~/.yarnrc.yml` didn't exist, and the sandbox stood in for it with an unreadable placeholder. On Linux and WSL2, each listed path should be created before deployment. Shell files need real content, because an empty `~/.bash_profile` or `~/.xinitrc` can break a login.

**Outside these limits.** Commands a developer types at the `!` prompt run outside the sandbox, as do commands matching the developer's own `excludedCommands` entries.